**The file card in Claude Code on the web**

In Claude Code on the web, a file card is shown when a cloud session can't open a file. The Claude Code 2.1.281 release notes of September 23, 2026 reported an improvement to this card. It now stated which of two causes applied: either the file no longer existed, or the session's permission settings blocked reading it. The item was listed for Claude Code on the web.